An email address that already has an account on your test server is the wrong one for checking how people sign up with Claude while adding your connector (beta on Claude Platform). So is a browser holding a login to your product. Pick a logged-out browser and a Claude account whose address is new to the test server. That address must also be included in the list on your test app named **Test users**.